Filling in the catalog entry for a new proposal generation Skill starts with three facts. The workflow that the Skill supports is written under Purpose. The sales team, or whichever team or person will maintain it, is written under Owner. The release currently deployed is written under Version. These are three of the five fields in the internal registry that an enterprise should maintain for its Agent Skills.